**Streaming seems pointless for a report generator**

*I thought streaming was only for chat UIs. My Rust tool asks Claude for one long report and saves it, and I want `max_tokens` at 64000. Surely the non-streaming call is the right fit?*

At that size it won't work: in the Claude API Rust SDK, `create()` with the default timeout fails before sending once `max_tokens` goes above 21,333. Streaming doesn't oblige you to process events, though. Add `accumulate()` so the stream assembles the finished message, then ask for that message straight away:

```rust
let params = params.max_tokens(64000);
let mut stream = client.messages().create_stream(params).accumulate().await?;
let message = stream.final_message().await?;
```

Your code ends up holding one complete message, with no event loop. Keep in mind that the SDK doesn't retry a stream after it starts.